**Handover note: where the end-customer ZDR check stands**

I'm moving teams on Monday, so here is the state of our eligibility work on Claude Platform. The background: before we offer zero data retention (ZDR) to the companies that buy from us, which Anthropic calls "end customers", we have to find out which of them qualify.

*Done.* The customer sheet is complete. Every row has the company's legal name and its primary domain.

*Partly done.* Each end customer that we mark as eligible needs its own user profile, and about half exist. If the team decides to separate traffic by workspace, we also need Legacy ZDR. Nobody has confirmed that we have it.

*Credentials.* On my laptop I used CLI sign-in, and you should do the same on yours. The scheduled job is a workload, so it authenticates with a Workload Identity Federation token that carries the `workspace:developer` scope. Either credential needs the developer role or higher.

*Code.* Claude Code wrote the first draft. To regenerate it, run `claude update`, open the repository that builds our requests, and enter:

```text
/claude-api customer-zdr-eligibility
```

The prompt fails if Claude Code runs through a cloud platform or a Claude apps gateway, or if telemetry is off. Keep customer names and Anthropic's eligibility list out of the session entirely.

*Blocked.* We don't have the eligibility list yet, because Anthropic provides it only after the company accepts the Platform Zero Data Retention terms. An admin of the organization that creates our user profiles does that under **Programs** in the Verification Portal. Please don't hurry them: accepting too early can give ZDR to end customers who aren't eligible, so read up on separating eligible traffic first.